Short answers are all a laundromat's machine-status bot needs, so its code always asked Claude to skip reasoning. Pointed at Claude Sonnet 5.6, the bot gets a 400: `"thinking.type.disabled" is not supported for this model`.

Claude Opus 5.6, Claude Sonnet 5.6 and Claude Opus 5.5 return this error for `thinking: {type: "disabled"}`, and also for `budget_tokens`, the older fixed token allowance for reasoning. On these three models the developer leaves the `thinking` parameter out and sets reasoning depth with `output_config.effort`. Its default is `medium`:

```json
"output_config": { "effort": "medium" }
```

Omitting the setting gives that same `medium` level. The laundromat bot deletes its `thinking` field and changes the effort value whenever it wants a different depth.